**No Approve or Deny prompt appears for a held message**

In an interactive terminal, Claude Code asks you to approve or deny a cross-session message that its inbound default has held. Some environments have no way to show that dialog, so the message is kept until the deadline set by `dialogExpiry` (five minutes by default). Non-interactive `claude -p` sessions behave like this, and so does the Desktop app.